**The side effect of `user.interrupt`**

`user.interrupt` closes a session's open tool calls on a self-hosted Claude Managed Agents server, yet it can also free the agent to answer an earlier message and call tools. For that reason you repeat it, checking after each one. Stop under either of these conditions:

* The session is `idle`, and the last interrupt has no newer `session.thread_status_running` event.
* The session is `idle`, and its newest `session.status_idle` event has `budget_reached` as its `stop_reason.type`.